Warehouse pickers wear headsets and ask a voice assistant, powered by the Claude API, where an item is shelved. Whenever Claude calls the inventory lookup tool, the headset goes quiet, and pickers repeat the question. Their supervisors, using a desktop version, face an empty panel at the same moment.

The application can cover this gap itself. In the voice product, it plays a short spoken holding phrase, such as "Looking that up," when a tool call starts. On the desktop, it shows a status line naming the tool currently running. Both fill the same silence that the `display` field on the thinking configuration addresses from the model's side, during thinking or tool calls. These touches change how long the wait feels more than its length, so the developer measures time until the user first sees or hears anything, plus time to first text and to finish.